Two friends building an inventory assistant for craft breweries record their Claude API setup in a shared document, copying values in after each change. The document has drifted from reality twice. They would prefer plain files with a version history, along with a quicker way to try the API from a terminal, where they already use Claude Code.

Anthropic launched the `ant` CLI on April 8, 2026, as a command-line client for the Claude API, and its three announced capabilities match their wish list. It allowed API resources to be versioned in YAML files, which replaces the hand-copied document. It enabled faster interaction with the Claude API from the command line. It also integrated natively with Claude Code. For this pair, the YAML versioning is the piece that addresses the drift.